A market researcher's agent has finished a long job and written several reports. She needs to find what it produced and pull the reports onto her laptop.

Output files from a Claude Managed Agents session are retrieved through Anthropic's Files API in two steps. First she lists the files by filtering on the session's ID with `scope_id`, and then she downloads each one from its content path:

```
List:      /v1/files?scope_id=<session_id>
Header:    anthropic-beta: managed-agents-2026-04-01

Download:  /v1/files/:id/content
```

The header on the list call matters. The Files API itself is out of beta, but the `scope_id` filter is the one part that still needs the `managed-agents-2026-04-01` beta header. If she writes the request by hand, she includes it on the listing call. Anthropic's SDK sets the Managed Agents beta header automatically.